Someone who wants to ask about cash, debt, payments, or accounting while working in Claude can find a plugin for that purpose in the Claude marketplace. The questions go to Embat, and the plugin carries the same name, Embat. Its page in the marketplace is located at claude.com/marketplace/plugins/embat.